High output-tokens-per-second inference in the Claude Messages API is called fast mode, and it is chosen per request. With some models, the request must also carry the beta header `fast-mode-2026-02-01`, so the requirement should be checked for the model in use. Fast mode is turned on by giving the value `"fast"` to the optional `speed` field, whose other value is `"standard"`:

```json
{"speed": "standard"}
```